The ramp skill, the student onboarding walkthrough in Anthropic's legal-clinic plugin (anthropics/claude-for-legal), loads its context from one file:

```
~/.claude/plugins/config/claude-for-legal/legal-clinic/CLAUDE.md
```

That file holds the clinic profile, practice areas, jurisdiction, handbook path, supervision style and practice-area templates. If it is missing or still has placeholders, the skill tells Claude to reply: "The clinic hasn't been set up yet. Ask [supervising professor] to run `/cold-start-interview` first."